Whether an organization processes protected health information (PHI) decides if accepting the terms on Claude Platform will give it access: only organizations without PHI processing qualify. The answer is the same for a company that has signed a Business Associate Agreement (BAA) with Anthropic and one that hasn't. The feature is neither HIPAA-eligible nor covered by the BAA, and PHI should never reach a workspace where it is on. It is the Enterprise Frontier Safeguards (EFS) beta.